**What should thread status events do to my pending calls?**

*I've been ignoring `session.thread_status_*` in my Claude Managed Agents client (Python), since every call should end with a result event anyway.*

That assumption fails for subagents. When the server closes a subagent's tool call, the session stream can show only the thread's status. Drop every call carrying that `session_thread_id` on `session.thread_status_terminated`, and on `session.thread_status_idle` when its `stop_reason.type` is not `requires_action`. An idle event with `requires_action` leaves the calls in place.

```python
match event.type:
    case "session.thread_status_idle":
        if event.stop_reason.type != "requires_action":
            drop_thread(event.session_thread_id)
    case "session.thread_status_terminated":
        drop_thread(event.session_thread_id)

def drop_thread(thread_id: str) -> None:
    for call in list(calls.values()):
        if call.session_thread_id == thread_id:
            del calls[call.id]
```

`calls` maps tool-use event IDs to their events.